Tomasz, a backend developer, liked the answers his colleague was getting from Claude about Hyperliquid traders, but he wanted the same numbers inside his own dashboard, with some of them updating live.

The colleague was using Coinversa Pulse, a plugin in the Claude marketplace, and its listing has a note for builders. The same data that the plugin brings to Claude is available over a REST API and through live WebSocket streams. On top of that, builders get builder-DEX revenue and user analytics. For Tomasz this meant two routes outside the chat: REST requests for data his application fetches, and WebSocket streams for the parts of the dashboard that should update as trading happens.